A project missing from Claude Enterprise spend results usually had no usage in the chosen date range, because only projects used in those dates appear. Very recent work may also be filed under an earlier tag or no tag at all, and this is usually corrected within a few days. Spend that has no home still shows up in the Spend by tag report: grouping by a tag puts valueless spend under "No tag," and grouping by project puts spend from outside projects under "Not in a project."